**How do I tell Claude Platform about GitHub Actions as a token issuer?**

*I'm setting up workload identity federation for our CI and I'm stuck on registering GitHub. What values go in?*

Workload identity federation (WIF) is configured through the Admin API, and GitHub Actions is registered as a federation issuer. In the Python SDK, authenticated with an `org:admin` OAuth token because this endpoint rejects API keys:

```python
issuer = client.beta.organization.federation.issuers.create(
    name="github-actions",
    issuer_url="https://token.actions.githubusercontent.com",
    jwks={"type": "discovery"},
)
```

The call takes a `name` for the issuer, GitHub's address in `issuer_url`, and a `jwks` setting, here `{"type": "discovery"}`. Keep the returned object: its `issuer.id` becomes the `issuer_id` of the federation rule that you create next with `client.beta.organization.federation.rules.create`.